**Where country, entity type and reference ID appear in a user profile**

The sample user profile for the Claude API's beta Get User Profile endpoint shows `"US"` as the `country`, `"business"` as the `entity_type`, `"active"` as the `account_status` and `"user_12345"` as the `reference_id`. It also has an `onboarded_at` timestamp of `"2024-11-02T08:15:00Z"`, and null values for `email_hash` and `name_hash`. None of these sit at the top level of the response; they are grouped inside an object named `external_user_details`.